**Q: Which AI model does Block use for its internal agent, and what do employees do with it?**

According to Anthropic's customer case study on Block, the company behind Square, Cash App, Afterpay and other financial services, Claude is the default model for the internal deployment of codename goose, Block's open source AI agent. Block accesses Claude through the Databricks Data Intelligence Platform. The combination is meant for staff in every role, not only engineers. Employees use it to connect internal tools and systems to one another, analyze complex data, produce SQL queries without needing technical knowledge, and automate workflows.